Lesson packs for a language school are assembled by an agent overnight, and a scheduler treats a session marked `running` as a sign that the agent is still writing. One morning a pack is half done, the agent has produced nothing for hours, and the status hasn't moved.

The session uses async tools in Claude Managed Agents (beta). With that setting, the agent makes its tool calls from short scripts that it writes. A model refusal or an error can stop the agent while those scripts stay open, and open scripts can keep the session `running`. The status alone doesn't show that the agent is making progress.

The scheduler should treat this as its own failure case. Besides `stop_reason`, it should read `stop_details` on idle events and read `session.error` events to detect a refusal or a failed turn.